**One of our teams hits its Claude Enterprise limit nearly every month. Should I just bump it up?**

Investigate before raising it. Time at limit on the Usage page shows when a group consistently approaches its limit. Run a smart report scoped to that group to see what the spend is producing, or send the group a short survey and ask directly.

The fix might be a lower effort cap or clearer guidance on which model to use. If the report shows high-value work, do raise the limit, because members who reach their limit are often your top adopters.

To catch these patterns, review group consumption weekly during the initial rollout and monthly after that.